**I assumed the JWTs from my Claude Tag `oauth2_jwt_bearer` credential last an hour. Also, where do I put `sub`?**

An hour is the ceiling, and the default is five minutes. This Bundle credential type has Claude Tag get an access token with a signed JWT. In the Claude API's beta Create Bundle Credential endpoint, the optional `jwt_lifetime_seconds` controls each JWT's validity. It accepts 1 to 3,600 and defaults to 300.

Two more optional fields set claims: `subject` fills `sub`, and `scope` fills `scope`. A null in either one leaves that claim out.

```json
{
  "auth": {
    "type": "oauth2_jwt_bearer",
    "audience": "https://auth.example.com",
    "issuer": "my-client",
    "private_key": "<unencrypted RSA PEM key>",
    "token_endpoint": "https://auth.example.com/token",
    "jwt_lifetime_seconds": 600,
    "subject": "svc-user",
    "scope": null
  }
}
```